Teams that want every developer to have the organization's own Claude Code plugins within reach can avoid having each person add the marketplace by hand. Put a reference to the marketplace in `settings.json` and check it in; each developer then gets it auto-added. The thing being referenced is an internal plugin marketplace, which an organization sets up to distribute plugins (bundles of LSPs, MCPs, skills, agents and custom hooks).